**Knowing which account a gateway credential belongs to**

A person signing in to Claude Code through a gateway can check which account is being used before any credential is stored, provided the gateway names that account. Afterward, the account appears in the output of `/status`. Signing out reaches further too, because `/logout` ends the session on the gateway as well, on the condition that the gateway advertises token revocation. Both changes apply to Claude apps gateway sign-ins, and both shipped in version 2.1.275 of Claude Code.